**Q: We figured spotting money loops between accounts would mean adding a graph database next to Atlas. How does the Claude Cookbook fraud agent do it?**

It stays in MongoDB. The fraud review agent on Claude Managed Agents has a custom tool called `detect_fraud_ring`, whose one required input is `account_id`. It traces the account's sender-to-recipient chain for circular-flow, mule or layering patterns. The host-side Python handler runs a `$graphLookup` pipeline, MongoDB's graph traversal stage, on the same collection, with `max_depth` defaulting to 4:

```python
def tool_detect_fraud_ring(coll, account_id, *, max_depth=4) -> dict:
```

The agent receives a ring summary. For the seeded account `ACC-RING-A`, that summary shows `network_size=4`, a circular flow and suspicious patterns.